**Anthropic Messages format with a reduced set of betas**

One gateway connection uses the Anthropic Messages format while Claude Code holds its `anthropic-beta` values and its assumptions about model capabilities to what Amazon Bedrock and Google Cloud's Agent Platform also accept. The restriction exists because the gateway involved could be routing to any upstream provider. Claude Code behaves this way after a developer signs in to a Claude apps gateway, the self-hosted gateway from Anthropic.